A site reliability engineer is tearing down a test environment. Terraform will not remove the container of agent memories that she created on Amazon Bedrock, although she never asked for any safeguard.

The safeguard is on by default. In the Anthropic Terraform provider, the `deletion_protection` argument of `anthropic_beta_bedrock_memory_store` defaults to `true`. With that value, Terraform refuses to destroy or replace the memory store, since either action deletes it.

Removing the store takes two steps, in order. First she sets the argument to `false` and applies that change:

```terraform
resource "anthropic_beta_bedrock_memory_store" "test" {
  name                = "User Preferences"
  deletion_protection = false
}
```

Only after that apply can she destroy the store. The same order holds for a replacement, such as the one caused by configuring a different `backend` value: turn protection off, apply, and then make the change.